**Q: My Claude Code plugin hook already has the settings file's frontmatter in a shell variable. How do I pull out one value, and what about values that have quotes around them?**

The plugin-settings skill, from the plugin-dev toolkit in anthropics/claude-plugins-official, handles both with one pipeline. `FRONTMATTER` holds the YAML lines extracted from between the `---` markers of the `.local.md` file:

```bash
VALUE=$(echo "$FRONTMATTER" | grep '^field:' | sed 's/field: *//' | sed 's/^"\(.*\)"$/\1/')
```

Each stage has one job. The `grep` finds the line that begins with the key, the first `sed` strips the key, and the second `sed` removes surrounding double quotes. Substitute your key for `field` in both places. For `enabled`, the skill writes:

```bash
ENABLED=$(echo "$FRONTMATTER" | grep '^enabled:' | sed 's/enabled: *//' | sed 's/^"\(.*\)"$/\1/')
```